A backend engineer at a logistics firm has a shipment-tracking agent with a switch for trimming long conversations. He is unsure where the trimming settings belong in the request, and which client method to call when the switch is on.

The agent loop in the Claude Cookbook context engineering notebook answers both questions with the Anthropic Python SDK. Context management settings travel in the Messages request as the `context_management` parameter, and beta features are listed in `betas`. The presence of `betas` decides the method:

```python
if context_management:
    kwargs["context_management"] = context_management
if betas:
    kwargs["betas"] = betas

if betas:
    response = client.beta.messages.create(**kwargs)
else:
    response = client.messages.create(**kwargs)
```

Here `kwargs` already holds `model`, `max_tokens`, `system`, `tools` and `messages`. Requests with betas go through `client.beta.messages.create`, and all others go through `client.messages.create`, so his one loop can serve both modes.